**Q: If I set Canva as my format in the Small Business plugin, it keeps updating one design and carries over my tables and links, right?**

Neither part holds. With the `canva` document preference in Anthropic's Small Business plugin, the document is created as a Canva Doc through the Canva connector, and each run produces a new design named with the date. Content is placed verbatim, subject to the limits in `shared/artifact-style.md`: no tables, charts or links in a Canva Doc.

When Canva is not connected for a given run, the plugin's `document-format.md` file tells Claude to say so and fall back to the HTML artifact, the default styled page. The deliverable is not blocked by the missing connection.